A push from Claude Code to the default branch of the current repository counts as everyday work in the Auto permission mode, as does a push to most other branches there. Branch names matter, though. When a non-default branch has a name that signals a deploy target, with `production` and `gh-pages` as examples, the general allowance does not cover it. Such a push is assessed on its own terms by auto mode's classifier, the separate model that screens Claude's actions.